A product director sends privacy counsel a quarterly roadmap of twelve items and asks which ones can move ahead.

The use-case-triage skill in the privacy-legal plugin of Anthropic's claude-for-legal repository runs batch triage when a user presents a feature list, roadmap or backlog. Claude is told to give a summary table first, with each activity's classification and key condition or blocker. The skill's template looks like this, where PIA is a Privacy Impact Assessment, DPIA a data protection impact assessment and DPA a data processing agreement:

| # | Activity | Classification | Key condition / blocker |
|---|---|---|---|
| 1 | [activity] | 🟢 Proceed | — |
| 2 | [activity] | 🟡 PIA required | Lawful-basis assessment needed; vendor DPA not in place |
| 3 | [activity] | 🟠 DPIA mandatory | Large-scale special category data |
| 4 | [activity] | 🔴 Stop | Privacy policy conflict — purpose limitation |

After the table, each non-PROCEED entry is expanded.